A museum archivist has a scan of a catalogue card and would like to put the picture's data straight into the configuration that launches her agent, so that it arrives with the opening message of each session.

The `anthropic_beta_deployment` resource in the Anthropic Terraform provider handles this with a base64 image source, found at `initial_events.user_message.content.image.source.base64`. It takes two strings. `data` carries the Base64-encoded image data, and `media_type` gives the image's MIME type, the label for its format. Examples are "image/png", "image/jpeg", "image/gif" and "image/webp".

Her scan is a PNG, so the content block in the user message reads:

```terraform
{
  image = {
    source = {
      base64 = {
        data       = "<Base64-encoded image data>"
        media_type = "image/png"
      }
    }
  }
}
```